**A command hook killed before its timeout in Claude Code**

A generous `timeout` doesn't protect a `PostToolUse` command hook in Claude Code after you interrupt a tool call with `Ctrl+Enter`. Such hooks run on the finished tool's result within a 10-second window, and any command hook still running at the end of that window is killed. If the work takes longer and you can give up the ability to block or rewrite the result, configure the hook with `async: true` so that it can run to completion.